Every Tuesday a meal-planning app ships a new build, and every Tuesday its long-running chats on Claude Fable 5.2 lose their earlier reasoning. The server fills in the system prompt template on each call, so a reworded sentence reaches conversations that began days earlier.

The cause is preserved thinking on the Claude API. Each `thinking` block has a `signature` that records the `system` prompt, the `tools` and the messages before it, and the API requires a replayed transcript to match that record. A changed prompt drops the later reasoning (`drop_block`) or fails the request (`error`).

The fix is to render the system prompt once, when the conversation starts, and save those exact bytes beside the transcript. Every later request in that conversation sends the saved bytes, not what the template would produce today. That holds through restarts, deploys, template updates and new client versions.